# Refactoring recipe: moving agent creation out of a request handler

A web service built on Claude Managed Agents calls `agents.create()` and then `sessions.create()` on every incoming request. The order is right, since a session always needs the ID of an agent (the saved configuration) that already exists. The frequency is wrong: agent creation is one-time setup.

**Step 1. Create the agent in a setup script.** Put `model`, `system`, `tools`, `mcp_servers` and `skills` in the `POST /v1/agents` body as top-level fields. Persist the returned ID and version.

**Step 2. Take authentication out of the MCP entries.** Each item in `mcp_servers` holds `{type, name, url}` and nothing about auth. Store the credential in a vault, the resource that holds secrets, with `client.beta.vaults.credentials.create`. If the credential is OAuth, delete any refresh logic from the service, because Anthropic renews the token itself using the stored refresh token.

**Step 3. Reduce the handler to session creation.** It loads the stored values and passes the vault along. These are the fields of the `POST /v1/sessions` body that the refactor touches, in Python:

```python
session_fields = {
    "agent": {"type": "agent", "id": agent_id, "version": agent_version},
    "vault_ids": [vault_id],
}
```

**Step 4. Ship behavior changes as updates.** A new system prompt goes to `POST /v1/agents/{id}` rather than into a second agent. An update that changes the agent produces a new version. The pinned form above keeps runs reproducible until the service stores the newer version, whereas the string shorthand `agent: "agent_abc123"` uses the latest version.